**We have a Kubernetes NetworkPolicy, so localhost is locked down too?**

*Our Claude browser agent runs in a pod with a strict NetworkPolicy, behind a cloud firewall. I assumed pages couldn't reach anything internal.*

Loopback is the exception. Rules enforced from outside the browser's container, and both of yours are examples, have no view of loopback traffic (`localhost`, `127.0.0.1`) within it. If those are the only rules you run with the beta browser toolset in the Anthropic Python or TypeScript SDK, a web page can connect to whatever is listening on loopback there. A DevTools port is one such listener. It exposes a list of the tabs the browser has open, along with the address that controls each tab.